After the Claude API rejects a request, the headers of its error response remain within reach of your Java code. Suppose a worker wants to record what `retry-after` said. The Anthropic Java SDK hands back a header's values as a list rather than a single value, and the lookup starts from the caught exception. The class to catch is `AnthropicServiceException`, and the method to call on it is `headers()`.

```java
try {
    Message reply = client.messages().create(params);
} catch (AnthropicServiceException e) {
    System.out.println("retry-after values: " + e.headers().values("retry-after"));
    throw e;
}
```